Ravi, a platform engineer at a fintech startup, runs Claude Code sessions on the company's own machines. He starts them through a shell script that forwards only a hand-picked set of environment variables, and he has workspace trust turned off. He is planning the move to version 2.1.339.

Two self-hosted runner changes in Claude Code 2.1.339 affect him. The first is a breaking change to `--trust-workspace false`. Before updating, he should put what sessions need into the host's `settings.json`: the allow rules, the folders (as full paths), the sandbox hosts and the model.

The second concerns which variables a wrapper script must pass on. Because Ravi's script uses a fixed list, that list now needs these three names:

```
SESSION_INGRESS_URL
CLAUDE_RUNNER_API_BASE_URL
CLAUDE_CODE_RUNNER_FORWARDER_ORIGIN
```